**Estimating effort: many AWS accounts, several regions. How does the Bedrock ZDR work multiply?**

It multiplies along two different lines. The access request for zero data retention (ZDR) happens once for each AWS account, with no repeat in each region, and a company with many accounts should make those requests through the AWS CLI instead of the Amazon Bedrock console. Checking your models and setting the retention mode is different: you do it in every AWS region that you use, and only in accounts that have ZDR.

Say you set up four accounts that each use three regions. That makes four access requests and twelve rounds of model checks and mode settings. Accounts kept without ZDR need neither.